A receiving clerk is asked to gather details on a suspect delivery. She has the part and the vendor, but the order paperwork is missing and she is unsure what she can leave blank.

The supplier-caused flag contract in Anthropic's claude-for-manufacturing plugin sorts these fields by behavior. Required are `part_number` / `part_number_verbatim`, `supplier_id` / `supplier_id_verbatim`, and `supplier_name`. Three items are marked "Degrades" instead of required: `lot_number` (the implicated material lot, paired with `lot_number_verbatim`), `purchase_order` (the PO the lot arrived on) and `qty_affected`. Whenever `qty_affected` is given, the unit of measure `uom` is required with it. `received_at` is optional. The field to chase is `part_revision`: it is nullable but required for sourcing, because `supplier-quote-request` hard stops on a revision mismatch, and a flag with no revision blocks.